**PostToolUse hook in .claude/settings.json**

`PostToolUse` with the matcher `Edit|Write` registers a Claude Code hook that checks files after each edit. The registration goes in `.claude/settings.json`:

```json
{
  "hooks": {
    "PostToolUse": [
      {
        "matcher": "Edit|Write",
        "hooks": [
          { "type": "command",
            "command": "${CLAUDE_PROJECT_DIR}/.claude/hooks/api-policy.sh",
            "args": [] }
        ]
      }
    ]
  }
}
```

The empty `args` list makes Claude Code run the script directly instead of through a shell. The script must be made executable with `chmod +x`. An `Edit|Write` hook does not fire when a shell command rewrites the file.